Devon is adding Claude Code to a continuous integration (CI) pipeline. No person is there to answer approval questions, and he already knows the short list of things Claude should be allowed to do. His first idea was to switch off all checks, which is far broader than he wants.

Claude Code's `dontAsk` permission mode is meant for this case: CI pipelines or restricted environments where you pre-define what Claude may do. Tool calls that would otherwise prompt are denied, though an installed mod can still approve some of them. Most calls approved by his `permissions.allow` rules run. He starts the mode with the `--permission-mode` flag:

```bash
claude --permission-mode dontAsk
```

When Devon tries it out, the status bar shows `⏵⏵ don't ask on`, which confirms the mode is active.